# Comparison: Zoom's Team Chat API and Chatbot API

The partner-built Zoom plugin in Anthropic's knowledge-work-plugins repository includes a reference skill named `build-zoom-team-chat-app`. It covers two Zoom messaging integration types and warns that they are not interchangeable, because a wrong early choice leaves authentication, scopes and endpoints mismatched.

| | Team Chat API | Chatbot API |
|---|---|---|
| Message appears from | The authenticated user | The bot |
| Send endpoint | `POST https://api.zoom.us/v2/chat/users/me/messages` | `POST https://api.zoom.us/v2/im/chat/messages` |
| Body fields | `message`, `to_channel` | `robot_jid`, `to_jid`, `account_id`, `content` |

**How the requests differ.** A Team Chat request carries an OAuth access token in `Authorization: Bearer <token>`, declares `Content-Type: application/json`, and names its destination by putting a channel ID in `to_channel`. The skill's sample response returns the message `id` and a `date_time`. A Chatbot request also uses a bearer token but addresses things differently. `robot_jid` holds the bot's JID, the bot identifier credential, read from the `ZOOM_BOT_JID` environment variable. `to_jid` and `account_id` are copied from the webhook payload fields `payload.toJid` and `payload.accountId`.

**How the features differ.** For the Team Chat API, the skill lists posting to channels or direct messages, listing a user's channels with metadata, creating public or private channels programmatically, replying to specific messages in threads, and editing or deleting messages.

The Chatbot API list centers on interaction. It includes rich message cards (headers, images, fields, buttons, forms), custom `/commands` that trigger webhooks, buttons with webhook callbacks, forms that collect user input, and dropdown selects for channels, members and date/time. It also lists LLM integration with models such as Claude or GPT.